Owen left Claude updating dependencies over lunch. An hour later the job has made no progress, and its icon has turned yellow. He wonders whether it crashed.

It hasn't. In Claude Code's agent view (research preview, opened with `claude agents`), yellow means Needs input: Claude is waiting on something only Owen can provide. That may be an answer to a question, a permission decision, or another prompt, such as a sandbox prompt to allow a network host or an MCP server's request for input.

A command that needs an attached terminal also holds an unattended session in this state. `/install-github-app` and the `/mcp` settings list are examples.

Owen selects the row and presses `Space` to peek at the pending question and reply, or presses `Enter` to attach to the full conversation.